**Is project-level cost reporting generally available, and does it work for token usage too?**

*I want to split our Claude spend by project. Is that GA? And is it only a cost thing, or can I split usage the same way?*

It isn't GA yet. Reporting usage and cost by project and project tag in Claude Platform's Usage and Cost Analytics API is in beta, under this beta header value:

```
analytics-usage-cost-2026-08-24
```

It covers both kinds of report. The usage endpoint and the cost endpoint each take the parameters that group or filter by project and by project tag. A project tag is a key and value of your own, such as `cost_code` set to `CC-4410`. So a grouping like `group_by[]=claude_project_id` is valid on either endpoint.